Each week, a philosophy seminar leader asks students the same thing: write a paragraph on how using AI affected your thinking. The first answers were thoughtful. By week six they are short and repetitive, and students groan at the prompt.

He is running a reflection-based assignment, a type covered in Claude Academy's Teaching AI Fluency course, and he has hit its known weakness. The lesson "Designing assignments for AI Fluency" says reflection-based assignments develop metacognitive awareness, meaning awareness of one's own thinking, but need variety to avoid fatigue. The lesson's examples include learning journals and personal policy statements. The remedy is to keep reflection in the seminar while changing its form, for instance by having students keep a learning journal for part of the term and write a personal policy statement at another point.